**XML tags also help with small inputs**

XML tags are not only for huge blocks of text in a Claude prompt. They can improve clarity even when the interpolated content, the values inserted into a template, is modest in size. One use is grouping several related inputs into a single tagged block. In a prompt that generates meal plans, an athlete's height, weight, goal and dietary restrictions can all sit inside `<athlete_information>` tags. With simple prompts, however, the improvement might not be dramatic.